Fewer readers are clicking links in the weekly email that Tomás sends for a cycling club, and the slide has gone on for a while. Looking at one report at a time hasn't told him why.

His club sends through Campaign Monitor, a marketing platform for creating, sending and measuring campaigns, which has a plugin in the Claude marketplace. With it connected, he can ask the question directly: "Click through has been dropping. What's driving it?" The plugin compares campaigns over time rather than treating each one alone, then explains the pattern. Its explanation draws on three things about the campaigns: their subject lines, their send dates and their content. Those are the factors Tomás can expect the answer to point to.